**Setting the language for spoken conversations with Claude**

Someone who wants to talk with Claude in Spanish, which like every non-English option is in beta, follows a path that depends on the device. Web and desktop users open Settings > Capabilities and look for Voice > Spoken language, falling back to Settings > General and Voice > Language when Voice is missing. Phone users open Settings > Voice and dictation, where "Language" appears under Voice mode. Each path sets the language of Claude's voice mode.